A payer organization may prefer to deny certain prior authorization requests automatically rather than pend them, as Anthropic's Prior Authorization Review Skill does by default. Two edits to the skill's `references/rubric.md` file in the anthropics/healthcare repository make that change. One switches the Action column of the decision table from PENDING to DENY for NOT_MET required criteria, invalid codes and a provider NPI (National Provider Identifier) that is not verified. The other updates Step 3 in "How to Apply These Rules" accordingly. The rubric calls this configuration Strict Mode.